**Q: Go SDK on Amazon Bedrock. When did the Mantle client show up, and did beta header handling ever change?**

Those were two separate releases of the Anthropic Go SDK (anthropic-sdk-go). The `AnthropicBedrockMantle` client for Bedrock arrived in version 1.32.0 on 2026-04-07, so earlier versions don't have it.

Beta header handling changed five months before that. Version 1.17.0, released on 2025-11-05, changed the SDK's Bedrock support to re-route beta headers through the request body. When you compare Bedrock requests from an older build with those from a newer one, 1.17.0 is the release where that difference begins. Since 1.32.0 came later, every version with the Mantle client postdates the 1.17.0 change.